# Administrator's rollout checklist: the Claude for Government Web import

Members who move from Claude for Government Web (the web app) to Claude Desktop connected to Claude for Government can copy their chats and projects across from the **Import & export** page in **Settings**. Check the following before telling them to begin.

**App version.** Each member needs Claude Desktop 4.29.0 or later, restarted after the update. Members can update it themselves or ask their IT administrator, so expect update requests.

**Disk space.** Plan for 10 GB free on every computer that will run the import.

**Network.** The import depends on a component that Claude Desktop downloads. If your network blocks `downloads.claude.ai`, deploy the offline installer. The Windows fleet checklist describes it under Installer and packaging.

**The first screen members will see.** If your organization also allows export and import between computers, Claude Desktop 6.6395.0 or later opens the import dialog on a step headed **Choose where to import from**. It has two rows. **From the web** is the web app import, and **From another computer** takes a zip file. Internal instructions for people coming from the web app should point them to **From the web**.

**Escalation.** A member may report that the **Import & export** page is absent, or that it says import is off. Verify the app version first. If the app is up to date and the problem remains, contact your Anthropic representative.